**Can I switch off the session survey in Claude Code through a settings file?**

*Fairly new to Claude Code here. There's a survey that shows up for sessions, and I'd prefer not to get it. I keep my configuration in settings.json, so is there something I can use there?*

There is. The key for this is `feedbackSurveyRate`, and it's what you use to turn off Claude Code's session survey from a settings file.

Don't confuse it with the controls for usage metrics and error reports, which take another form. Those are the environment variables `DISABLE_TELEMETRY`, `DISABLE_ERROR_REPORTING` and `CLAUDE_CODE_DISABLE_NONESSENTIAL_TRAFFIC`, which you set in the shell or under a settings file's `env` key. `feedbackSurveyRate`, by contrast, is a settings key in its own right.